To get the court docket monitor from Anthropic's anthropics/claude-for-legal repository running as a Claude Managed Agent, a team supplies an API key and three MCP endpoint URLs. The location of the jurisdiction-rule tables goes in `GDRIVE_MCP_URL` (a substitute is allowed). The deployment's Trellis and CourtListener endpoints, authenticated as the platform requires, go in `TRELLIS_MCP_URL` and `COURTLISTENER_MCP_URL`. Once those and `ANTHROPIC_API_KEY` are exported, the deploy script is run with the template's name, `docket-watcher`:

```bash
../../scripts/deploy-managed-agent.sh docket-watcher
```